The `allow_mcp_servers` flag in a `limited` Claude Managed Agents (beta) environment defaults to off, and leaving it `false` is recommended. Its SDK spellings are `allowMcpServers` (Java), `allowMCPServers` (PHP), `AllowMcpServers` (C#), and `AllowMCPServers` (Go). The flag opens no host to sandbox code, since Managed Agents makes MCP connections from Anthropic's servers. To use an MCP server you operate or trust, add its host to `allowed_hosts`. Be aware that code in the sandbox can then reach that host too.